The fto-triage skill calls its "This is not a freedom-to-operate opinion" disclaimer the loudest guardrail in the ip-legal plugin of Anthropic's claude-for-legal repository. Claude is told to put it at the top of every output without dropping or softening it. The disclaimer says the decision to launch, make, use, sell or import is a business decision informed by a formal freedom-to-operate (FTO) study and counsel's judgment, and that a registered patent attorney or agent evaluates before anyone relies on the triage for a product decision.